`/auto-mode-setup` is a Claude Code slash command listed among the additions in version 2.1.304 (October 19, 2026). The release described it as a guided setup that reads your project and your recent sessions in order to teach auto mode, one of Claude Code's permission modes, about your environment. That version also made the command available on Bedrock, Vertex, Foundry and the Claude apps gateway, and in sessions where telemetry is disabled.

```
/auto-mode-setup
```